Hannah is building an ordering tool for a Zoom partner. She found a worked sample in the Zoom plugin's files showing how to chain several calls together, and she wonders whether to copy the URL paths straight from it. The rest-api skill of the partner-built Zoom plugin, in the GitHub repository anthropics/knowledge-work-plugins, splits these jobs between two places.

The Zoom Commerce API reference, `skills/rest-api/references/commerce.md`, is meant for endpoint discovery and inventory, and its methods and paths are generated from the `paths` object of the official Zoom API Hub OpenAPI document. The `../examples/` folder is meant for orchestration patterns, "not as the canonical source of path names." Hannah can borrow the sequencing of calls from the examples, then confirm each path, such as `POST /commerce/order`, against the Commerce reference.